**Design note: a synchronization dashboard for plugin marketplaces**

This note covers a dashboard built on the Claude Enterprise Plugins API that shows how each plugin marketplace last synchronized with its repository. It reads four fields of the `plugin_marketplace` object: `source`, `sync_status`, `last_sync_ended_at`, and `last_sync_read_sha`.

**Status column.** `sync_status` reports how the latest synchronization went. The values are `success`, `in_progress`, and four failures: `failed_content`, `failed_transient`, `failed_auth`, and `failed_limits`. A `null` means that no synchronization has been attempted. The dashboard consults `source` before it flags a `null`. For `manual` marketplaces an attempt never happens, so `null` is permanent and normal there.

**Time column.** The label is "last attempt finished", not "last success". `last_sync_ended_at` marks the end of the most recent attempt whether it succeeded or failed. One case needs a special display: a repository that is connected but has not yet synchronized reports the marketplace's creation time in this field. A marketplace that is not synchronized reports `null`.

**Commit column.** `last_sync_read_sha` holds the commit that the last synchronization read, for example `9fceb02d0ae598e95dc970b74767f19372d61af8`. The dashboard does not label it as the commit members are running, since the served versions did not necessarily come from it. It too is `null` when the marketplace is not synchronized.

**Actions.** The dashboard has no buttons to create a marketplace, connect a repository, or delete a marketplace. Those operations belong to claude.ai. Through the API, the dashboard can read marketplaces and set the default installation setting of an organization marketplace.